# Where project knowledge lives in Claude Code

Claude Code pairs a model that reasons about code with built-in tools for file operations, search, execution and web access. Extensions are features added on top of those tools to customize what Claude knows, connect it to external services and automate workflows. Three of them govern what information Claude works with and where the work happens.

CLAUDE.md is the file for project context, conventions and instructions. It loads at session start and stays in every request, which suits rules such as "Use pnpm, not npm. Run tests before committing." Keep it under 200 lines and move reference material into skills.

Skills supply domain expertise and reusable workflows. A skill is a markdown file of knowledge, workflows or instructions, such as an API style guide or a deployment checklist invoked as `/deploy`. By default only its name and description load at session start, and the full content loads when the skill is used. Claude picks skills by matching the task against their descriptions, so vague or overlapping descriptions can lead it to load the wrong skill or miss a useful one.

Subagents take work out of the main session. A subagent runs its own loop in an isolated context and returns a summary, which keeps the main conversation from bloating. It normally starts with CLAUDE.md and git status. The built-in Explore and Plan agents start with neither, and an agent whose definition sets `omitClaudeMd` starts without the user, project and local CLAUDE.md files.

Setup instructions, examples and configuration options for CLAUDE.md, Skills and subagents are in a dedicated guide for each feature. Dynamic workflows, cross-session messaging, MCP, hooks, plugins and marketplaces each have a guide of their own as well.